# Troubleshooting Guide for Claude Code Base Action Contributors

Claude Code Base Action runs Claude Code inside GitHub Actions workflows. Contributors run its workflow on their own machines with the integration test script `./test-local.sh`, which uses Docker and `act`, a tool from the nektos/act project. The questions below match common situations to the advice in the project's contributing guide.

**Is Docker running?** Docker must be running before `act` is used. Check with:

```bash
docker ps
```

**Is `act` missing?** The `./test-local.sh` script installs it when it is not present. On macOS, that installation requires Homebrew.

**Is the API key set?** The integration script requires `ANTHROPIC_API_KEY` to be set to an Anthropic API key.

**Are you on an Apple Silicon Mac?** No manual flag is needed when you use `./test-local.sh`. To avoid compatibility issues, the script adds `--container-architecture linux/amd64` by itself on those machines.

**Do you need more detail from a local run?** Call `act` with the `-v` flag, which produces verbose output, and pass the key as a secret:

```bash
act push -v --secret ANTHROPIC_API_KEY="$ANTHROPIC_API_KEY"
```

**Did the problem appear at runtime in GitHub Actions?** The GitHub Actions logs are the place to look for runtime issues.

**Are you tracing your own code during development?** The guide suggests `console.log` for debugging in development.

**Do you only want the unit tests?** They have their own command, separate from the integration script:

```bash
bun test
```